**Editing CLAUDE.md, output styles and skill visibility from VS Code**

If you want to open or create a CLAUDE.md file, the kind Claude reads for instructions, type `/` in the Claude Code VS Code extension's prompt box and select **Instructions** (extension v2.1.274 or newer). Choosing an output style (v2.1.257 or newer) or building your own (v2.1.261 or newer) happens under **Output styles** in that same menu. Adjusting the visibility of a skill is the job of `/skills`, whose minimum extension version is v2.1.280.